A solutions architect working through an agent-refactoring exercise keeps notes on each change, and he wants a small set of labels for the general idea behind every fix.

The StockPilot workshop, in the `agent-decomposition` folder of anthropics/cwc-workshops, supplies four. Its `.claude/CLAUDE.md` instructs Claude Code to explain before it edits, and that explanation must say which framework principle the change maps to. The principles are compute-over-context, typed-contract, policy-as-skill and scope.

The mapping belongs in one short paragraph alongside two other points: what is wrong with the current state and what the change does. When the architect asks Claude Code to "do step N" or "fix this," that paragraph is meant to come before any edit, so he can copy the named principle into his notes. The decision framework itself is described in the workshop's README.md under "The decision framework."